Customer-owned storage buckets for Enterprise Frontier Safeguards (beta), the Amazon S3 buckets that hold a Claude workspace's Sealed Safety Data, can share an AWS account. Several may live in one account even when they belong to different Anthropic organizations. The resources still stay separate. Every organization needs a bucket and a KMS key of its own, and every bucket needs its own CloudFormation stack or, if you deploy with Terraform, its own folder.